**The deprecation warning in anthropics/claude-plugins-community**

The README of anthropics/claude-plugins-community, the deprecated GitHub repository of community plugins for Claude Cowork and Claude Code, begins with a warning for people who use it. It tells them to find plugins at claude.ai/plugins instead. The warning also covers plugins already in place: "Plugins you installed from this marketplace may stop loading, so please install them again from there." In that sentence, "there" means claude.ai/plugins.